**Reads and writes compared: scopes for the Claude Admin API's connector endpoints**

The connector endpoints of the Claude Admin API are in beta on Enterprise plans, and HIPAA organizations are excluded. Their operations fall into two groups, those that read information and those that write changes. Each group has its own rule about scopes, the named permissions that a call to the API must carry.

| | Reads | Writes |
|---|---|---|
| Purpose | View connectors and connector requests | Change a request or a block |
| Scope rule | Any one of three scopes is accepted | One specific scope is needed |
| Scope names | `read:connectors`, `read:org_audit`, or `read:compliance_org_data` | `write:connector_requests` |

On the read side, an admin can list the organization's connectors and list its connector requests, and the API shows who asked for each one. Because three scopes are accepted as alternatives, a caller that holds `read:org_audit` or `read:compliance_org_data` can do this listing without also holding `read:connectors`.

The write side covers decisions. An admin can approve a connector request or deny it, and when denying can choose whether the connector is blocked as well. Admins can also set blocks on connectors and remove them. For writes there is no set of alternatives: the needed scope is `write:connector_requests`, and none of the three read scopes stands in for it.